A QA tester files a bug: the team's Windows app shows "connected" the instant its request to enter a Zoom call returns without error, yet the participant has not appeared in the meeting. In the Zoom Windows Meeting SDK, a `Join()` call that returns `SDKERR_SUCCESS` does not mean the app is in the meeting yet. The authentication guide in the Zoom plugin for Claude (anthropics/knowledge-work-plugins) has its example print "Join() called, waiting for MEETING_STATUS_INMEETING..." at that point. The real signal arrives later, through the `onMeetingStatusChanged` callback on the `IMeetingServiceEvent` listener.

```cpp
void onMeetingStatusChanged(MeetingStatus status, int iResult) override {
    switch (status) {
    case MEETING_STATUS_INMEETING:
        g_inMeeting = true;
        break;
    }
}
```

The fix is to move the "connected" label into that case, so it appears only when the status reports `MEETING_STATUS_INMEETING`.